Scores, tags and perf figures such as `latency_s` have to come from somewhere when the report builder of `/claude-api build-eval` draws its table for a Claude-powered app. It reads them case by case from a file holding one JSON object per case, and each variant (a version of the app, stored in `baseline`, `v1`, `v2` and so on) needs its own copy. A variant without it has no data. The file is `results.jsonl`.